**Where does a project's memory go in Claude Desktop on 3P?**

*Our team runs Claude Desktop against our own cloud provider, and I just started using projects. When Claude saves notes during a project task, do they land in the same pile as my regular notes?*

No. In Claude Desktop on third-party (3P), every project has its own memory folder, named with the project's ID:

```
local-agent-mode-sessions/.../spaces/<projectId>/memory/
```

A task that runs inside a project reads and updates the notes in that folder, and so does a scheduled task inside the project. Those tasks don't change the files under `local-agent-mode-sessions/.../memory/memory/`. A Chat conversation inside a project can also read and update the project's memory.